**Q: Once the invention-intake skill has screened a disclosure, what can I have Claude do next?**

The memo from this skill, in the ip-legal plugin of Anthropic's claude-for-legal repository, lists five next steps, and Claude offers to draft something for each:

1. Commission the prior-art search: a search request with claim concepts, inventors, technology classification and any known references.
2. Go back to the inventor for more facts: follow-up questions on the open items.
3. Route to outside counsel for § 101 (subject-matter eligibility) or patent-vs-trade-secret judgment: a transmittal summarizing the findings and the specialist judgment needed.
4. Decline: the standard inventor thank-you, with the disclosure archived along with the declination reason.
5. Flag for trade secret instead: a note to whoever owns trade-secret classification.